An automation engineer has a Claude Code workflow script that builds an extremely deep chain of nested values, about 50,000 levels, and hands it back. It ran fine before, but after an update it fails with an error mentioning a nesting limit.

Claude Code 2.1.299 changed plugin hooks and workflow scripts to refuse values they hand back that nest deeper than 28,000 levels. The error names the limit, which identifies the cause. Workflow scripts previously allowed 100,000 levels, so her 50,000-level value was acceptable under the old ceiling and is refused under the new one.

To get the script working on 2.1.299, she has to restructure what it hands back so the nesting goes no deeper than 28,000 levels. The same ceiling applies to any values her plugin hooks hand back.